Whether a failed refresh needs a corrected request or a new sign-in depends on what went wrong. For apps in the beta of signing in with Claude, an expired or no-longer-valid refresh token means the person has to sign in again, and the error for it is `invalid_grant`. A request naming a scope outside what the person approved is fixed by sending only approved scopes or dropping the `scope` parameter; that case is reported as `invalid_scope`.